Priya runs a help desk agent on the Claude API that has to answer within a minute, and her system prompt says "be quick." The agent still keeps looking things up long after the caller has given up. The instruction fails because a Claude model has no clock of its own and can't innately tell one second from ten minutes.

The fix is to show the model a clock. Before each request, her code appends the elapsed time, measured against the limit, to the end of the newest user message, as in `elapsed 12s / 60s`. The model then paces its work to finish inside the limit and usually finishes well before it. The clock is only a signal that the model reads, so Priya also keeps a timeout in her own code for cases where the model doesn't respect it.